**I'm drafting a budget for a Claude Opus 5 job. What does it charge per token, and is the batch discount only on input?**

Claude Opus 5 (`claude-opus-5`) has a base price of $5 per million input tokens and $25 per million output tokens. The Batch API discount is 50%, and it covers output as well as input, which works out to $2.50 and $12.50 per million tokens.

Take a job with 10 million input tokens and 2 million output tokens. At base price it costs $50 for input plus $50 for output, or $100 in total. Sent as Batch API requests, the same job costs $50.